# Self-test: predicting `skillOverrides` results in Claude Code

The `skillOverrides` setting maps skill names to one of four visibility states. `"on"` lists name and description to Claude, `"name-only"` lists just the name, and `"user-invocable-only"` hides the skill from Claude; all three keep it in the `/` menu. `"off"` hides it from Claude and from the menu.

**1. A skill has no entry. What is its state?**
Claude Code treats it as `"on"`.

**2. `deploy` is `"off"`. Does an Agent SDK caller see it in the advertised command list?**
No. Besides the terminal `/` menu, `"off"` removes the skill from the command lists advertised to Agent SDK callers and to Remote Control clients.

**3. Someone invokes that hidden skill by its full name. What happens?**
The skill doesn't run, and the `skillOverrides` error comes back.

**4. Project settings contain `"review": "off"`. Is the bundled `/code-review`, whose alias is `/review`, hidden?**
It isn't. User, project and local settings match entries against skill names only, so the entry applies to a skill named `review`.

**5. Managed settings contain `"checkup": "off"`, where `checkup` is the alias of `/doctor`. Does it apply?**
Yes. Entries under an alias reach the underlying skill from managed settings or from a file passed with `--settings`. Before v2.1.260 they didn't, wherever they were set.

**6. Can an alias entry make a skill more visible?**
Never; it can only restrict further.

**7. Managed settings hold entries for both `checkup` and `doctor`. Which wins?**
The `doctor` entry, because the skill's own name takes precedence there.